A training coordinator can't get Claude to open a PDF handbook or a OneNote notebook through the Microsoft 365 connector. Neither carries any marking that her company restricts.

The likely cause is sensitivity label blocking, in beta for Claude Enterprise plans. Besides refusing the Microsoft Purview labels on the organization's list, Claude blocks content when it can't determine the label. For the PDF, she checks whether it is encrypted, password-protected, or damaged. Her Microsoft 365 admin checks that the required SharePoint and Purview settings are on, including co-authoring for files with sensitivity labels and PDF support.

The notebook is a different case. OneNote, Loop, and Whiteboard items are always refused while the list has at least one label. Claude also can't replace the content of a file when Microsoft reports any label on it, because replacing the content could remove the label.